Will a session see its old `/workspace` contents again after time spent on release 0.16.x or earlier of self-hosted Claude Managed Agents with Docker Compose? It will once you upgrade again, and the contents match what was there before the rollback. This holds only for a session that wasn't archived, deleted, or lost in a restore. For those three cases the upgrade deletes the session volume instead, so copy it in advance.